# How to Triage a Dispute with an Advertisement and a Patent

Consider a matter involving both a competitor's comparative ad and an asserted patent. The `infringement-triage` skill in the ip-legal plugin (`anthropics/claude-for-legal`) handles mixed facts by running each right separately.

1. **Start the skill.** With no argument, it asks which right is at issue and asks for the facts.

```
/ip-legal:infringement-triage
```

2. **Run the ad through trademark mode.** For a comparative ad or a claim about product attributes, the skill directs Claude to Lanham Act § 43(a), 15 U.S.C. § 1125(a). The elements are materiality, falsity or misleading nature, deception, commercial speech and injury.

3. **Sort the statement.** It is flagged as literally false, implicitly false or puffery. The category matters because puffery is not actionable.

4. **List the substantiation.** Record the evidence the claimant already has and the evidence it still needs.

5. **Check the trademark output.** It should contain a factors table showing what cuts each way, a "not a finding" conclusion line, and a closing routing suggestion measured against the enforcement posture in the practice profile (aggressive, measured or conservative).

6. **Turn to the patent, number first.** Claude is told to look for a `D`, `RE` or `PP` prefix before anything else. `D` sends the matter to the design patent branch. `RE` marks a reissue patent, which is handled as the utility patent it reissued, with flags for intervening rights under §252, the recapture rule and the original-patent requirement. `PP` marks a plant patent, covering asexually reproduced plant varieties under 35 U.S.C. §161; the skill does not analyze these and routes them to plant-patent counsel.

7. **Send both results for attorney review** before acting on either.